Two engineers at a logistics startup are planning a small service that looks up their MCP tunnels. Marek has found `GET /v1/organizations/tunnels/{tunnel_id}`, and Aiko has found `/v1/tunnels`. They cannot agree on which path belongs in the design document.

Aiko's choice is the right one for new work. The path Marek found is Get Tunnel, a deprecated endpoint of Anthropic's Admin API that retrieves one tunnel in the organization by ID. It has been superseded by `/v1/tunnels` on the Claude API, and it will be removed after a migration window. New integrations should use `/v1/tunnels`.

The two also differ in what a request carries. For `/v1/tunnels`, the service sends the beta header `anthropic-beta: mcp-tunnels-2026-06-22` and authenticates with a WIF token that has the `workspace:manage_tunnels` scope. The deprecated Admin API endpoint remains usable by existing integrations during the migration window.